**What kind of key writes Claude Code settings for an RBAC Group?**

New to the admin side. I want to push Claude Code managed settings to one RBAC Group over the API. Will any API key from our organization do?

**Answer:** No. The endpoint `POST /v1/organizations/claude_code/managed_settings/rbac_groups/{rbac_group_id}` accepts an organization-level Admin API key, and that key must have the `write:claude_code_managed_settings` scope. Both parts matter: the key type and the scope. The endpoint belongs to the Claude Code Managed Settings API, a beta for Claude Enterprise organizations only, so the request also needs the header `anthropic-beta: ce-claude-code-managed-settings-2026-10-06` alongside the key.